**What do I give up if I drop Claude Opus 5.5 to low effort for coding tasks?**

About 9 points of pass rate, in exchange for a 62% lower cost, on Anthropic's internal coding benchmark of 134 repository tasks run on Claude Managed Agents. Effort is the setting that trades intelligence for latency and cost within one model, and `medium` is the default for Claude Opus 5.5.

Working alone at `medium`, Claude Opus 5.5 passed 72.1% of attempts at $4.78 USD each. At `low` it passed 63.0% at $1.84 USD each. The 95% interval is 59% to 64% for the saving, and 5.0 to 13.3 for the 9.1 percentage point drop. Costs are list-price token costs with 5-minute prompt caching, without session runtime.